**What calls do I need to create, look up, rename and remove a team in Zoom Revenue Accelerator?**

Four operations cover it, as listed in the Revenue Accelerator API reference of the Zoom plugin in anthropics/knowledge-work-plugins. Creation goes to `/zra/team`, and the other three address an existing team by its ID:

```
POST   /zra/team            CreateTeam
GET    /zra/team/{teamId}   GetTeamDetail
PATCH  /zra/team/{teamId}   UpdateTeam
DELETE /zra/team/{teamId}   DeleteTeam
```

`CreateTeam` makes the team and `GetTeamDetail` returns its detail. `UpdateTeam` has a broad-sounding ID, but its listed summary is "Update Team name", which makes it the rename call. `DeleteTeam` deletes the team. Note that all four paths use the singular `team`.